**Q: Our cluster only hands out IPv4 addresses to pods. So I can ignore IPv6 when I lock down Claude Code's self-hosted runners behind the Agent Proxy, right?**

No. On Kubernetes, the runner egress rule for the self-hosted Agent Proxy (public beta) is a NetworkPolicy that limits what runner pods can reach. It depends on a network plugin that enforces both ingress and egress policies, and the plugin must enforce them over IPv6 as well, even when pods get only IPv4 addresses. To test that, add the node's IPv6 addresses to the egress check script, which prints `PASS` on each line when the rule works.

Look at your other policies too. NetworkPolicies add up, so remove any other policy that allows the runner pods more than this rule does.